`enabled` is the channel setting for whether Claude is on in Claude Tag, Claude's teammate role in Slack. A `null` value in the Claude Tag API (beta, Claude Enterprise only) means the channel stores no choice of its own and inherits the state. Since a channel inherits from its workspace, and the workspace from the organization's Slack defaults, finding the real state requires reading what applies in the channel.